While recording screencasts of his terminal, a technical writer named Felix keeps getting the question "How is Claude doing this session?" in the middle of a take. His company runs Claude Code on Google Cloud's Agent Platform, so he expected prompts like that to be switched off already.

That prompt is Claude Code's session quality survey, and it is on by default on every provider: the Claude API, Google Cloud's Agent Platform, Amazon Bedrock, Microsoft Foundry and Claude Platform on AWS. It is an exception to the default-off behavior that metrics, error reports and `/feedback` reports have on the four cloud providers. Felix disables it the same way on any of the five:

```
CLAUDE_CODE_DISABLE_FEEDBACK_SURVEY=1
```

Setting `CLAUDE_CODE_DISABLE_NONESSENTIAL_TRAFFIC` would stop surveys too, along with all other non-essential traffic, but it also disables feature-flag evaluation, which can make Remote Control unavailable.